**Q: Does Anthropic have any recorded session on testing AI agents? I'd like something with real cases rather than theory.**

Yes. "Evals for AI Agents: How Product Builders Get the Most Out of Every New Model" is an on-demand webinar on claude.com. Anthropic's Applied AI team presents it, and its subject is evaluating AI agents. "Evals" is short for evaluations. The featured speakers are Preston Tuggle and Jimmy Chan, both of Applied AI at Anthropic. On your second point, the session uses real examples from startups building on Claude, and Anthropic's description says viewers will leave with something they can put into practice the same week.